Your library, the Claude sidebar row that keeps chats and artifacts together, is limited to certain plans and platforms. As announced on December 14, 2026, it is available on the individual Free, Pro, Max, and Ultra plans, on the web and Claude Desktop. Team and Enterprise plans keep the Artifacts row in the sidebar, and the Claude mobile apps keep the Artifacts row too.